**I manage our Console org. Claude Code users got `Credit balance is too low` after one project burned through everything. How do I fix it and stop a repeat?**

When the error comes from a Console organization running out of prepaid credits, add credits at platform.claude.com/settings/billing. That is the immediate fix.

Two settings help with prevention. On the same billing page, consider enabling auto-reload so that the balance refills before it hits zero. To deal with the runaway project, set per-workspace spend caps in the Console, which prevent a single project from draining the organization's balance.